A graduate student writing a history of software standards needs two details for a footnote: what earlier design inspired the common format that AI assistants use to reach outside tools, and when it was released to the public.

The format is the Model Context Protocol (MCP), an open standard defining how large language models communicate with external systems. Its creators at Anthropic, David Soria Parra and Justin Spahr-Summers, based the design on the popular Language Server Protocol. They open-sourced MCP in November 2024 with Anthropic's support. The stated purpose of releasing it openly was to ensure that the entire AI ecosystem could benefit. As a result of being open-source, MCP lets anyone build an MCP Server or an MCP Client.